A landscaping-quote tool calls Claude from a workspace whose data Anthropic stores, and the developer has no plan to set up a company bucket. The owner still asks which settings the team can adjust without changing where the data lives.

Enterprise Data Controls fits this case. A workspace that uses it stays on Anthropic-managed storage, where Anthropic stores encrypted copies of prompts and responses. On Claude Platform, two options give additional control over that data:

- Use a customer-managed key.
- Turn off Anthropic Human Review, the setting under which a small, specialized team at Anthropic can review what automated safety monitoring finds.

Neither option changes the storage location. The workspace remains on Anthropic-managed storage, so it isn't on Enterprise Frontier Safeguards (EFS), the beta offering that provides Zero Data Retention (ZDR) by writing Sealed Safety Data to customer-owned storage.